A developer at a travel agency is adding a subtitle panel to the staff's Windows app for Zoom calls with partners in Seoul and Moscow. Before wiring incoming caption text into the panel, she asks what form the text arrives in and what to do with it before showing it.

According to the captions guide for the Windows Zoom Meeting SDK in the Zoom plugin (anthropics/knowledge-work-plugins), caption text is `zchar_t*`, a wide string, and it should be converted to UTF-8 for display. The guide lists this under Unicode handling among its common pitfalls. The type appears in the listener method that is called when a manual closed caption is received:

```cpp
virtual void onClosedCaptionMsgReceived(
    const zchar_t* ccMsg,
    unsigned int sender_id,
    time_t time
) override;
```

Her handler therefore takes `ccMsg`, converts it from the wide string to UTF-8, and passes the converted text to the panel.